**An empty app frame after turning on HTTPS**

Olu gave his team's MCP Inspector web client a certificate by setting `INSPECTOR_TLS_KEY_PATH` and `INSPECTOR_TLS_CERT_PATH`. The page now loads over `https://`, yet the inventory widget in the Apps tab is blocked, and the browser reports mixed content.

The Apps tab shows MCP Apps (tools that carry UI) in a sandboxed iframe served by its own listener. By default that sandbox URL is plain `http` on the bind address, so an `https://` Inspector page blocks the frame. Olu's two TLS variables cover the UI listener only and leave the sandbox on `http`. The same block happens when the page is `https` through a proxy.

Behind a TLS reverse proxy, the fix is to set `MCP_SANDBOX_FULL_ADDRESS` (and `MCP_APP_ORIGIN_FULL_ADDRESS`) to each listener's public `https://` address. Neither may share an origin with the Inspector UI.